A language-exchange app runs its conversation-starter agent on self-hosted Claude Managed Agents with the `vertex` provider. The agent names `claude-haiku-4-5`, but the team's Google Cloud account has that model as `claude-haiku-4-5@20251001`. The developer considers editing the agent definition.

The server setting `model_id_overrides` covers a cloud account whose ID for a model differs from the one that the server sends. Uncomment those lines in the provider's sample settings, with the Claude API ID on the left and the account's ID on the right:

```yaml
inference:
  provider: vertex
  region: us-east5
  project_id: my-project
  model_id_overrides:
    claude-haiku-4-5: claude-haiku-4-5@20251001
```

The mapping can't swap in another model. The server builds every request for the model that the agent names, so the two IDs must identify the same one.